**Following one page load through a TypeScript browser agent**

Suppose Claude calls `navigate` with `https://example.com/report` through the browser toolset, a beta class in Anthropic's TypeScript SDK. The `urlPolicy` function sees that address and nothing after it. The page's images and scripts, a link Claude clicks, a form it submits and any redirect all go unchecked by the policy, so each can reach a host the policy would have refused.

The next layer is the request hook, the function the automation library runs ahead of each request. With Playwright, the hook should call the same check as the policy, which keeps the rules in one place:

```typescript
const ALLOWED_HOSTS = ["example.com", "iana.org"];
const SCHEME_PREFIX = /^[a-z][a-z0-9+.-]*:/i;

// An example, not a production policy.
function isAllowed(url: string): boolean {
  if (url.toLowerCase() === "about:blank") {
    return true;
  }
  const withScheme = SCHEME_PREFIX.test(url) ? url : `https://${url}`;
  const parsed = URL.parse(withScheme.replaceAll("\\", "/"));
  const host = parsed?.hostname ?? "";
  const listed = ALLOWED_HOSTS.some((name) => host === name || host.endsWith(`.${name}`));
  return (parsed?.protocol === "http:" || parsed?.protocol === "https:") && listed;
}

await context.route("**/*", (route) =>
  isAllowed(route.request().url()) ? route.continue() : route.abort("blockedbyclient")
);
```

A script on an unlisted host is now aborted. Three kinds of traffic still pass unseen: WebSocket handshakes, service-worker requests and redirect hops. Block service workers, and use a hook that does see handshakes and redirect hops to check those two. Since `isAllowed()` accepts only the `http:` and `https:` protocols besides `about:blank`, turn `ws://` into `http://` and `wss://` into `https://` before handing it a WebSocket address.

The last layer is an egress policy, meaning outbound rules that the container's network enforces. It handles requests that interception never observes, and it addresses the fact that the URL policy doesn't see where a hostname resolves. Rules applied from outside the container are blind to loopback traffic inside it.